**Q: I'm writing the auth layer for our LLM gateway. Where in the request will I find the developer's credential from Claude Code? I was only going to read `x-api-key`.**

Reading only `x-api-key` would miss some requests. Claude Code puts the developer's gateway credential in `Authorization`, in `x-api-key`, or in both, depending on which credential variable the developer set. What `Authorization` holds also varies with how the developer signed in. With company sign-in, it carries that sign-in's token. With a claude.ai login, and neither a gateway credential nor company sign-in, it carries the claude.ai login's token. Have your auth layer check both headers and account for those token sources.